Annotating a PDF collaboratively can proceed as a loop in which markup gets proposed, the proposal is reviewed together, and further rounds follow. Claude's PDF Viewer plugin, which shows PDFs in a live interactive viewer, has a slash command dedicated to that way of working. The command for proposing markup, reviewing it together and iterating is `/annotate`.